**The aims of the GNU GPL version 3, as its preamble states them**

Version 3 of the GNU General Public License is dated 29 June 2007 and is copyrighted by the Free Software Foundation. It describes itself as a free, copyleft license for software and other kinds of works. Its text, which the third-party notices of Anthropic's anthropics/skills repository reproduce for FFmpeg, may be copied and distributed verbatim by anyone but may not be changed.

The preamble explains its central word directly: "When we speak of free software, we are referring to freedom, not price." The license is designed so that users can distribute copies and charge for them if they wish, receive source code or get it if they want it, change the software or use pieces of it in new free programs, and know that they can do these things.

Developers secure those rights in two steps, according to the preamble. First they assert copyright on the software. Second they offer the license, which gives legal permission to copy, distribute and/or modify it. The preamble adds that there is no warranty, and that modified versions must be marked as changed so earlier authors are not blamed for problems in them.

Two threats receive specific attention. Some devices deny users access to install or run modified software although the manufacturer can do so, and this version was designed to prohibit that practice for products for individuals to use. The other threat is software patents, and the preamble says the GPL assures that patents cannot be used to render the program non-free.